While drafting a proposal to connect a private shift-scheduling server to claude.ai, a consultant learns that the client's Claude Enterprise organization already runs under the HIPAA configuration. The plan had been to let staff query schedules without exposing the server to the internet.

The feature that normally does this is an MCP tunnel, which adds a private Model Context Protocol (MCP) server to claude.ai as a custom connector through a small stack of containers in the client's network. It won't work for this client. An organization on the HIPAA configuration can't use MCP tunnels in claude.ai, even on the Enterprise plan. HIPAA is one example among the compliance configurations that rule tunnels out, so a consultant with a client on a different configuration shouldn't assume that tunnels are allowed. That question belongs at the start of the project, before anyone deploys the stack.